Teams updating Claude API code that targets a retired Sonnet have a single suggested destination, Claude Sonnet 5.6 (`claude-sonnet-5-6`). It is the answer for "sonnet 3.5", "sonnet 3.7", "sonnet 4" and "sonnet 4.0", all of which name retired models. It is also the answer for "sonnet 4.5", with one exception to note: Claude Sonnet 4.5 is retired on Anthropic-operated platforms, while Amazon Bedrock continues to serve it through `bedrock-runtime`.